A cleanup script is under review at a company that makes a recipe-costing agent for caterers. Whenever the log shows `something already exists at the memory store's path`, the script deletes the named directory straight away.

The script skips a necessary check. A self-hosted worker for Claude Managed Agents (beta) logs that line both when a killed worker left a memory store directory behind and when another session on the same filesystem is still using it. Before deleting anything, find out whether a worker is still running a session that uses the path.

- **A worker is still running one:** leave the directory alone. That worker removes it once it finishes with the session.
- **No worker is:** remove the directory that the log line names. Any edits inside it that had not synced to the store are lost.